**When a Claude Code session on Default changes model or will not start**

A session on the Default option may refuse to start and print an error naming a settings key to fix. That is the end of a search Claude Code performs after the default model is blocked while `enforceAvailableModels` is not enforcing an allowlist. It first tries an unblocked version in the same family, next a permitted Sonnet and then Haiku model as lower-cost families, and finally the first `availableModels` entry naming a permitted model. The block that triggers this comes from `deniedModels` or `availableModelsMatch` (v2.1.283 or later).